Effort and thinking are separate controls on the Claude Messages API, and turning off the second does not cancel the first. With thinking (Claude's reasoning before a reply) off, Claude starts on its answer or its first tool call right away, and no reasoning blocks appear in the response. The effort level continues to apply to the text that Claude writes and to the tool calls that it makes.